**What's `egress.clusterCIDRs` for in the self-hosted Claude Managed Agents sandboxes chart, and what do I put in it on GKE?**

It lists cluster addresses that sandboxes must not reach. With `egress.mode: publicInternet`, sandboxes can reach the public internet, and since a cluster's API endpoint usually has a public address, they could reach that too. On Google Kubernetes Engine (GKE), print the address using your cluster's name:

```bash
gcloud container clusters describe my-cluster --format 'value(endpoint)'
```

Then list it in the sandboxes chart's values:

```yaml
egress:
  mode: publicInternet
  clusterCIDRs:
    - 203.0.113.10/32
```

The chart already blocks `10.0.0.0/8`, `172.16.0.0/12`, `192.168.0.0/16`, and `100.64.0.0/10`; add any pod, service, or node range outside those four. In this mode sandbox code can still send any data it can read to the internet, so agents handling sensitive data or untrusted content need a narrower mode chosen before install.